**Agents and environments in Claude Managed Agents**

An agent and an environment are the two things every Claude Managed Agents session needs. The agent defines the model, the system prompt and the tools. The environment is the container the agent runs in. Neither has to be rebuilt for each conversation: you can create them once and reuse them across many customers and sessions. A retail brand could define one "Personal Shopper" agent and one environment and start every customer's session from that pair. Claude Managed Agents is in public beta.